**Reference card: `EnvironmentWorker` memory sync options by SDK language**

`EnvironmentWorker` runs tool calls for self-hosted sandboxes in Claude Managed Agents (beta) and keeps attached memory stores in step with their local directories. Two options govern that syncing.

| | Python | TypeScript | Go |
|---|---|---|---|
| Interval | `memory_sync_interval` | `memorySyncIntervalMs` | `MemorySyncInterval` |
| Unit | seconds | milliseconds | duration |
| Delete propagation | `memory_sync_deletions` | `memorySyncDeletions` | `MemorySyncDeletions` |
| Where to set | constructor or `client.beta.environments.work.worker()` factory | options object | `environments.EnvironmentWorkerOptions` |

**Interval.** The default is 15 seconds and the floor is 5 seconds. Going lower than the default narrows the period in which memory is stale and raises the count of memory-store requests.

**Delete propagation.** This option decides whether a file removed locally is also removed from the store. Under `"enabled"`, the default, the worker deletes the file from the store once a later sync confirms that it is still gone. In Go the default is the zero value, `environments.MemorySyncDeletionsEnabled`, so leaving the field unset enables deletes. Under `"disabled"` the worker never deletes from the store. Uploads and downloads behave the same whatever the value.

**The same setting three ways.** Each snippet syncs every 10 seconds and only logs would-be deletes.

```python
EnvironmentWorker(client, environment_id=..., environment_key=..., workdir="/workspace",
                  memory_sync_interval=10, memory_sync_deletions="log_only")
```

```typescript
new EnvironmentWorker({ client, environmentId, environmentKey, workdir: "/workspace",
  memorySyncIntervalMs: 10_000, memorySyncDeletions: "log_only" })
```

```go
environments.EnvironmentWorkerOptions{
	Workdir:             "/workspace",
	MemorySyncInterval:  10 * time.Second,
	MemorySyncDeletions: environments.MemorySyncDeletionsLogOnly,
}
```

The unit is the detail to check when copying between languages: ten seconds is `10` in Python, `10_000` in TypeScript and `10 * time.Second` in Go.